**Seeing a status line program's errors on macOS or Linux**

To read the error messages from the program behind the status line, the text shown above the message box in Claude Desktop on third-party (3P), reproduce the conditions that the app runs it in. On macOS or Linux, open a new terminal window, change to `/`, and pipe test JSON into the program through `env -i` with Claude Desktop's `PATH`. The last command prints the exit code, and any code other than 0 hides the line in the app.

```bash
cd /
echo '{"session_id":"test","cost":{"total_cost_usd":1.24}}' | env -i HOME="$HOME" PATH=/usr/bin:/bin:/usr/sbin:/sbin /opt/example/bin/status-line
echo "exit code: $?"
```